Reading oldest first does not always get through a very large local session (one that runs on a user's machine) in the Claude Compliance API. When a request to `GET /v1/compliance/apps/sessions/local/{session_id}/messages` fails in that direction because the page is too large, retrying will not help. The exporter keeps what it has already read, records the session as incomplete and continues with the other work; then someone contacts the Anthropic representative, quoting the `request-id` header value. The 400 that triggers this path carries `transcript_page_read_limit_exceeded` in `error.details.error_code`.